# Troubleshooting: log output breaks a Python MCP server over STDIO

**Symptom.** A Model Context Protocol (MCP) server written in Python and using STDIO (standard input and output) stops working after a debugging line like this one is added to a tool:

```python
print("Processing request")
```

**Cause.** By default, `print()` sends its text to stdout. On a STDIO-based MCP server, anything written to stdout corrupts the JSON-RPC messages, and the server breaks. The rule for this kind of server is absolute: never write to stdout.

**Fix.** Remove every `print()` call from the server, and log through the standard library's `logging` module, whose output goes to stderr. Each module gets one logger, created with `logging.getLogger(__name__)`, and tools call that logger:

```python
import logging

logger = logging.getLogger(__name__)

logger.info("Processing request")  # writes to stderr
```

**"The same line caused no trouble in my other server."** Check whether the other server is HTTP-based. Standard output does not interfere with HTTP responses, so an HTTP-based MCP server can log to it safely. The restriction belongs to STDIO servers, which means that code copied from an HTTP server into a STDIO server should be searched for writes to stdout first.

| Server type | Logging to stdout |
|---|---|
| STDIO-based | Never, because it corrupts the JSON-RPC messages |
| HTTP-based | Fine |

**Check before closing the issue.** Search all modules of the STDIO server for `print(`, replace each match with a `logger` call, and confirm that every module that logs defines its own `logger = logging.getLogger(__name__)`.